For a project that only needs to watch token usage and its calls to the Sessions API, the Message Batches API, and the Messages API, the choice of OpenTelemetry setup on Claude Platform does not change what it sees of those four things. They are reported under API tracing, they are reported under Anthropic SDK tracing, and they are reported when a team enables the two options at once.